After a two-day shoot, a hotel group's content producer has a batch of new photos. They need to go into the company's brand library, be sorted by property, be labeled, and be seen by a reviewer. The library is in Frontify, and she already does much of her work in Claude.

The Frontify plugin for Claude handles each of those steps. Its Claude marketplace listing says users can upload files, sort them into folders or collections, and apply metadata, meaning descriptive information attached to each file. It also says users can route assets straight through review workflows.

For her batch, she would upload the photos through the plugin, sort them into a folder or collection for each property, apply the metadata, and then send the photos into a review workflow.